**Q: I came across something called "bolna" on the Claude marketplace and have never heard of it. What is it, and what would I use it for?**

Bolna is a voice AI platform for building and running phone-calling agents, according to its listing on the Claude marketplace. The bolna entry there is a connector, meaning a link that lets Claude work with your Bolna account. The listing sums up its purpose in one line: "Manage Bolna voice AI agents and review call history and transcripts from Claude." In practice, someone who has agents on Bolna can ask Claude to look over those agents' configurations or go through their call history and transcripts. You need a Bolna account to use it.